**Q: I'm new to connectors and our firm has a DeepIP login. How do I hook it up to Claude, and does it matter that we're in Europe?**

Region does matter, because DeepIP has a separate MCP (Model Context Protocol) URL for each of two regions. Setup takes two steps. First, add the DeepIP MCP URL that matches your region as a custom connector in Claude. Second, sign in with a DeepIP account.

For Europe, the URL is:

```
https://app.eu.deepip.ai/mcp
```

For the United States, the URL is:

```
https://app.deepip.ai/mcp
```

A firm in Europe would use the first one. After sign-in, the connector gives Claude read-only search and retrieval over DeepIP's patent and IP-legal sources.